A district nurse supervisor opens the month's figures and sees a sudden jump in young patients. He cannot tell whether something has gone wrong or something has gone right.

A health team at the International Rescue Committee (IRC) met a similar moment in its Burkina Faso pilot, where offline dashboards were built with Claude. According to Kristy Crabtree, the IRC's Global Lead of Technology for Programs, the dashboard surfaced a spike, and the team saw it quickly and spoke with frontline workers about what they were doing. Those workers had already changed how they communicate with youth in health facilities about preventing and responding to sexually transmitted infections (STIs). Crabtree said the spike was not a cause for alarm. The team confirmed that the modified outreach was working, because more young people were coming in to seek services.